**Accepted values for `organization_ids[]`**

`organization_ids[]` takes either of the two organization identifiers in the Claude Compliance API: the `uuid` returned by List organizations, for example `5a1b2c3d-4e5f-6789-abcd-ef0123456789`, or the `org_`-prefixed form. Three queries offer the filter: the Activity Feed, retrieval of chats and messages, and the remote session list. It is unavailable on the local session list, which has no organization filter.